A script that streams a Claude API request and then saves only the completed reply needs no event loop at all. The C# SDK assembles the final `Message` itself and can hand it over from a single awaited expression. The script builds a `MessageCreateParams`, starts the stream and ends the chain with `Aggregate()`:

```csharp
var parameters = new MessageCreateParams
{
    Model = "claude-opus-5-6",
    MaxTokens = 64000,
    Messages = [new UserMessageParam { Content = "Write a haiku" }]
};

Message message = await client.Messages.CreateStreaming(parameters).Aggregate();
```

Code that must also handle events uses `.CollectAsync(aggregator)` in place of it.